Plain source in the reply and a rendered copy below the turn is the expected look when an eval runner attaches a model's output to that turn. The full report viewer for hill-climbing evals of Claude apps normally gives fenced `html`, `svg` and `json` blocks a render toggle, but it suppresses that toggle whenever the same turn has `attachments`. The runner should list the output there once. The claude-api skill names this behavior "one slot per artifact".